**Q: A coworker mentioned an Anthropic workshop where Claude plays Minecraft. What is it, and how do you win?**

That is Agent Battle, found in Anthropic's `anthropics/cwc-workshops` GitHub repository. It is a 45-minute hands-on workshop on Claude Managed Agents. Each participant configures an agent by choosing a model, a system prompt, skills and MCP tools. Anthropic's cloud runs that agent, and the agent drives a Minecraft bot on the participant's own machine over MCP.

The player with the most diamonds wins, and ties go to whoever used the fewest tokens. Only a participant's best single run counts. The repository labels Agent Battle a workshop demo that is not maintained and does not accept contributions. It is not an official Minecraft event, and Anthropic is not affiliated with Microsoft or Mojang.